**Q: When a new model launches, I check its published benchmark scores and switch if they're higher. Is there a better way to tell whether it will help my research?**

Claude Academy's AI Fluency for Scientists (beta) cautions that new models come out often and that their public scores say little about your own work. Its part titled "Set benchmarks for the progress that matters to you" offers a repeatable way to measure whether AI is improving at the tasks you care about. You build your own five-task benchmark, so that when a model is released you can tell in minutes whether it is better at your work. You also decide in advance what you will do when it is.